Ji-woo is a platform engineer whose company sends Claude Code traffic through an LLM gateway, a server that sits between the developers and the models. Colleagues in a distant office report trouble discovering the gateway's models. She times the gateway's `/v1/models` endpoint from their network and sees it answer in about five seconds.

That is longer than Claude Code waits by default. The timeout for LLM gateway model discovery through `/v1/models` has a default of 3 seconds. Claude Code 2.1.269 (September 11, 2026) added an environment variable to extend it:

```
CLAUDE_CODE_GATEWAY_MODEL_DISCOVERY_TIMEOUT_MS
```

Ji-woo sets this variable for the affected developers to a timeout that covers the gateway's slow response. It concerns the `/v1/models` discovery timeout specifically. Before rolling it out she has each person run `claude --version` to confirm they are on 2.1.269 or later.